Filling out a vendor questionnaire, a chief information security officer at a clinical-stage biotech needs to find out which certifications Anthropic holds, which sub-processors it uses, and what it commits to regarding data. Anthropic's Trust Center is where the company publishes those three things: certifications, sub-processors and data-handling commitments. According to Anthropic's Enterprise AI Transformation Guide for Life Sciences, those commitments include the availability of HIPAA-eligible offerings to customers who execute a Business Associate Agreement. HIPAA is a United States privacy framework that, the guide says, may apply when AI touches patient data in clinical trials or real-world evidence. The condition is part of the fact: the HIPAA-eligible offerings are for customers who execute that agreement. The officer can answer the questionnaire from the Trust Center's published material. Anthropic lists it among resources that many life sciences customers have found useful.